`user_outbound_calling_rule` names the resource in Zoom Phone's user-level outbound calling scopes. In the granular OAuth scopes reference of the Zoom plugin for Claude (anthropics/knowledge-work-plugins), it is paired with the read, write, update and delete actions:

```
phone:read:user_outbound_calling_rule:master
phone:write:user_outbound_calling_rule:master
phone:update:user_outbound_calling_rule:master
phone:delete:user_outbound_calling_rule:master
```

Each scope is listed with `:admin` as well as `:master`. They apply to the user-level endpoints for outbound calling countries and regions and for exception rules.